Double brackets are the detail to notice in `[['model' => 'claude-opus-4-8']]`: an outer list, and an inner array keyed by `'model'`. The Anthropic PHP SDK describes refusal fallback models this way in both places it accepts them. One is the server-side `fallbacks` argument, sent with the beta header `server-side-fallback-2026-07-01`. The other is the class for client-side retries on providers without server-side support:

```php
use Anthropic\Lib\Middleware\RefusalFallbackMiddleware;

$fallbacks = [['model' => 'claude-opus-4-8']];
$middleware = new RefusalFallbackMiddleware($fallbacks);
```

For the middleware, the string should be the chosen provider's model ID.